Priya runs IT for a design agency where some staff use Macs and others use Windows laptops. She wants every developer's copy of Claude Code to follow the same centrally set rules, and she would prefer not to write each deployment file from a blank page.

The `examples/mdm` directory of the anthropics/claude-code GitHub repository gives her somewhere to begin. It holds example templates for deploying Claude Code managed settings through four routes: Jamf, Iru (Kandji), Intune, or Group Policy. Managed settings are the settings an organization pushes to its machines, and MDM refers to the device management tools that do the pushing.

The templates are meant as starting points. Priya picks the files that match her tools and adjusts them to fit the agency's needs. They are community-maintained and may be unsupported or incorrect, so checking them is her job.